**Plugin (Claude Code)**

A Claude Code plugin is a directory that holds skills, agents, hooks, and MCP servers together with a file named `plugin.json`. That file is called the manifest, and it gives the plugin its name. Claude Code treats the whole directory as a single unit when loading it. Because of that packaging, a plugin can be handed to other people, installed in more than one project, or published to a marketplace.